Keeping a personal copy of a Claude artifact takes more than a data export, which lists artifacts only as links. The way to do it is to open the artifact and export or download it where that is offered, bearing in mind that its saved data may be missing from the copy. The exported links fail if the artifact is no longer available, and opening them requires signing in with an active Claude account that has access.